A disabled location in `injection_location` (the `{header, body}` switch on a Claude Managed Agents environment-variable vault credential) is left exactly as the sandbox wrote it. Take this setting:

```json
{"injection_location": {"header": true, "body": false}}
```

If the agent's code puts the credential's placeholder, the opaque string that stands in for the secret, into the request body, the platform does not substitute it and does not strip it. The third party receives the literal placeholder string in the body.